Rosa runs a small language school and has hired a contractor to build a bot that sits in Zoom sessions from a Docker container. The contractor needs to tell the library which session to enter, what name to show, and how to handle sound on a machine without speakers.

In the quick start of the Zoom plugin's video-sdk/linux skill, those details go into a `ZoomVideoSDKSessionContext` for the Zoom Video SDK:

```cpp
ZoomVideoSDKSessionContext ctx;
ctx.sessionName = "my-session";
ctx.userName = "Linux Bot";
ctx.token = "jwt-token";
ctx.audioOption.connect = true;
ctx.audioOption.mute = false;
ctx.videoOption.localVideoOn = false;

// For headless: Virtual audio speaker
ctx.virtualAudioSpeaker = new VirtualSpeaker();

IZoomVideoSDKSession* session = sdk->joinSession(ctx);
```

The `token` field holds a JWT. The example connects audio unmuted and leaves local video off. For headless use, `virtualAudioSpeaker` is set to a virtual audio speaker object, `new VirtualSpeaker()` here, because the skill notes that Docker and headless environments have no audio devices.